**To shrink or grow the Claude button, I planned to set new height, padding and icon sizes by hand. Sound right?**

That's more editing than the design allows. Resizing the sign-in or Linked billing button of Claude Platform OAuth (beta) means changing one line, `font-size: 0.875rem`. The size inside the `font` shorthand stays untouched:

```css
font: 500 0.875rem/1.4286 ui-sans-serif, system-ui, -apple-system, "Segoe UI",
  Roboto, "Helvetica Neue", Arial, sans-serif;
font-size: 1rem; /* changed from 0.875rem */
```

Height, padding, corner radius, logo and gap follow automatically. Each is written as `calc(Nem / 14)`, where N is its size in pixels when the text is 14 pixels. The 1-pixel border and the focus outline are the exceptions and keep their size.